**Two of us tried dictation in Claude Code today. I got `Voice mode needs a Claude.ai account`, and my coworker got `Voice mode is disabled by your organization's policy`. Same problem?**

These have different causes. Your message means Claude Code couldn't find a usable claude.ai sign-in at the moment you ran `/voice` or began recording. Run `/login` to sign in again.

Your coworker's message isn't about sign-in. An administrator policy for the organization turns off voice dictation. The next step there is to contact the organization administrator, who can confirm whether voice dictation is available for your organization.